**Results grouped by `user_profile_id`: missing rows and the null row**

`user_profile_id` grouping in the Usage and Cost Analytics API has two behaviors that parsing code should expect. First, a user profile (a customer's record in Linked billing, the Claude Platform OAuth beta) is returned only if it had usage within the requested time range. Second, one kind of row has null in place of an ID. It collects usage that named no profile, along with usage that is metered outside requests, such as code execution container time.